Do you need to filter the work queue of a self-hosted Claude Managed Agents environment? If each polled item goes straight to the SDK worker's `handle_item`, no, since that method performs the check for you. If your own code starts containers from polled items, yes: some items are not sessions and should be ignored. Launch a container only when the value `"session"` appears in the item's `work.data.type`.